**I'm a bit nervous about letting an AI build my automations. If I create one with the Workflow Builder for GoHighLevel plugin, it stays switched off until I say otherwise, right?**

Yes, according to the plugin's listing in the Claude marketplace. It states: "New workflows are saved as drafts and go live only after your separate yes." Creating a workflow and launching it are two steps in Workflow Builder for GoHighLevel. The design-automation skill saves a new workflow as a draft after you approve it, and the publish-automation skill puts a workflow live after a last check and a separate yes from you. Approving the draft is therefore not the same as approving the launch.